Anthropic's Admin API can stand in for the Claude Console during one phase of customer-managed encryption key (CMEK) setup on Claude Platform: adding an AWS KMS key and attaching it to a workspace. Creating the key and writing its key policy come earlier and take place in AWS. Scripting doesn't soften the warning about attachment. It can't be undone, so the key can't be removed from the workspace or replaced, and deleting the key leaves its data unrecoverable by Anthropic.